A worker you write yourself, Google Cloud credentials in place of the environment key, and a `user.custom_tool_result` event sent by that worker for every custom tool's result: this is the arrangement for self-hosted sandboxes in Claude Managed Agents (beta) on one platform. Custom tools here are the tools that your own code executes. The platform is Claude Models on Google Cloud (Anthropic managed).